Two storefronts share one codebase at a garden-supply company: one stack runs in the United States and another in the European Union. The platform engineer likes each stack's Claude traffic to stay on its own side of the Atlantic but doesn't want to depend on a single location.

Multi-region endpoints of Claude Models on Google Cloud (Google managed) fit this. They give data residency within a broad geography and higher availability than one region offers. There are two:

| Region value | Host for cURL | Requests go to |
| --- | --- | --- |
| `"us"` | `aiplatform.us.rep.googleapis.com` | any United States region |
| `"eu"` | `aiplatform.eu.rep.googleapis.com` | any European Union region |

Each stack passes its own region value when creating the SDK client, such as Python's `AnthropicVertex`. Models newer than Claude Sonnet 4.6 can run this way, unlike on single-region endpoints. On Claude 4.5 and later models, multi-region costs 10 percent more than the global endpoint.